**Haiku is Haiku, right? If thinking titles are listed for both Haiku versions on Bedrock's `bedrock-runtime`, I can swap one for the other without thinking about it?**

Both are listed, but not on equal terms. Claude Haiku 5.5 and Claude Haiku 4.5 each have beta support for thinking titles, the short status lines streamed over the Messages API while Claude reasons, on Amazon Bedrock's `bedrock-runtime` endpoint. Haiku 4.5 comes with a warning attached: Claude 4.6 and earlier models might reject the beta header, `thinking-display-titles-2026-12-01`, with a 400 error. Haiku 5.5 has no such note.

So a swap from Haiku 5.5 down to Haiku 4.5 can turn a working request into a 400. If it does, omit the header and use a display value other than `"titles"` for Haiku 4.5.